Sign in with Claude is added by plugin developers from their plugin's MCP server, which makes Claude a sign-in option for that plugin. Anthropic introduced the feature in beta on December 16, 2026 to simplify signing up. Its stated reasoning is that when someone is new to a product, the sign-up step can often be the place where a potential new user falls off.